A wedding photographer named Tobias had Claude build him a helper for drafting client follow-ups, and now he wonders whether strangers can browse to it in a public catalog. A fellow photographer asked him where to look it up.

What Tobias made is a plugin, a package of skills, commands, and connectors, created through **Create with Claude** in claude.ai or the Claude desktop app. A plugin made this way is for its creator and lives on that person's account. It is not a listing in Anthropic's plugin directory, so his colleague won't find it there. Listing it is a separate submission: the directory reads plugins from a GitHub repository, so a plugin that lives only on an account can't be submitted as it is.